API keys are the wrong credential for modifying telemetry destinations (the OTLP endpoints that receive spans) on the Claude API. A Console Admin API key is always refused for such changes, and other API keys are refused by default. Two credentials work: an admin sign-in to the `ant` CLI, or an `org:admin` token for a service account that has the admin role. Give the token to any job that rotates the credentials in a destination's headers. If the job's key is refused, the old credentials remain, and deliveries fail when the observability platform revokes them.